Two colleagues at a logistics firm compare notes about their plugins in Anthropic's directory. Both were told no, yet Ana's outcome touched only one release, while Devon's whole submission stalled. They wonder whether they received the same kind of decision.

They didn't. Anthropic's directory makes two different decisions. A refusal stops one version of a plugin, which is what happened to Ana. A rejection stops the submission until it is resubmitted, which is what happened to Devon, and the directory stops scanning a rejected submission in the meantime.

Either decision can be appealed if the developer thinks the directory got it wrong. Each of them would open the plugin from **Submissions** in the developer portal at claude.ai/directory/manage and select **Appeal this decision**. Devon must do so before editing or resubmitting, or the rejection can't be appealed.